`display_name` is the required string that names a Bundle credential in the Claude Tag API, a beta available only to Claude Enterprise organizations. The name has to fit on one line. It can't be blank, and it can't contain the text `sk-ant-`. A value such as `Cloud Storage reports` meets all three rules.